Nesting a union directly inside one of several combined schemas makes the Claude API reject a structured outputs schema with a 400 error:

```json
{
  "allOf": [
    { "type": "string" },
    { "anyOf": [{ "const": "on" }, { "const": "off" }] }
  ]
}
```

The limit belongs to `allOf`. Once it lists two or more schemas, none of them may directly hold `anyOf`, `allOf`, or `$ref`. Members that contradict each other, such as mismatched `type` values, fail the same way. Other uses of `allOf` are supported. Claude 5.5 and earlier models differ in some rules.